**Detecting the "transcript is too large to read" error**

*Q: My exporter greps error messages for "too large" on all Claude Compliance API session calls. Is that a sound way to catch oversized transcript pages?*

Use the error code. This 400 has the same `invalid_request_error` type as other bad requests, and its wording might change. What identifies it is `error.details.error_code` equal to `transcript_page_read_limit_exceeded`.

You also need the check in only one place. The sole endpoint that returns it is `GET /v1/compliance/apps/sessions/local/{session_id}/messages`, which serves transcripts of local sessions, the ones that run on users' machines. It can occur for a page of a very large session. When you see the code, do not resend the same request.